Sales reps at a commercial-kitchen equipment dealer talk to Claude from a browser at the office, a desktop app at home and a phone on site visits. The developer who supports them wonders whether key coverage differs by device, and why her trace collector shows gaps.

The device makes no difference. On Claude Enterprise with customer-managed encryption keys (CMEK), chats in the unified Claude experience, which brings chat and Cowork together, are encrypted with the dealer's key on the web, in Claude Desktop and in the mobile apps.

The gaps have a separate cause. CMEK turns off OpenTelemetry export from Cowork sessions in the cloud, and in the unified Claude experience that includes whatever part of a chat runs in the cloud. Her collector will receive nothing for that part, so its absence should not trigger an alert.